**What good outcomes look like for MCP authorization work**

Two results mark success for authorization work in the Model Context Protocol (MCP): extensions that have shipped pick up multiple independent, interoperable implementations, and proposals already reflect feedback from across topics by the time Core Maintainers review them. The artifacts along the way include published meeting notes, reports on deployments and interoperability, conformance scenarios, reference implementations, and SEP proposals or ext-auth specifications carrying recorded feedback. These are the stated goals and outputs of the MCP Authorization Interest Group.